**An allowlist that never saw the advertiser's page**

Logs from a recipe-collecting agent show visits to an advertiser's domain, even though the developer's address check allows only three cooking sites. The check was never called for those visits.

In the browser toolset (beta, Python and TypeScript SDKs), that check is the URL policy, passed as `url_policy` or `urlPolicy`. The SDK calls it before each `navigate` to a URL, and `navigate` calls are all it sees. The requests a page makes do not pass through it. Neither do pages that open some other way, such as a clicked link or a redirect, which is how the agent reached the advertiser.

To cover those paths, intercept requests in the driver, the developer-supplied code that operates the browser. The URL policy stays useful for direct navigation, and the driver handles what a page loads or opens afterward.